**Why would Claude Opus 5 instructions fit my Claude Opus 4.8 code?**

*Skeptical here. They're different models. What do they have in common that matters for a Claude Fable 5.2 migration?*

They match on the points where Claude Fable 5.2 departs from both. Claude Opus 4.8 and Claude Opus 5 each accept `thinking: {type: "disabled"}`, forced tool choice, and the `computer_20251124` computer use tool. Each returns the text between tool calls as `text` blocks, and each is available under legacy zero data retention (Legacy ZDR) arrangements. Claude Fable 5.2 returns 400 errors for disabled thinking, forced tool choice and, outside Amazon Bedrock, `computer_20251124`. It puts that narration in `thinking` blocks and requires 30-day retention unless Anthropic expressly authorizes Legacy ZDR. So the same steps apply, with Claude Opus 4.8-specific changes taking precedence where they differ.